# The files of a matter: `matter.md` and `history.md`

In the matter-workspace skill of the employment-legal plugin (claude-for-legal, Anthropic's GitHub repository), each client engagement, called a matter, has its own folder. Two files in it follow fixed patterns.

`matter.md` describes the engagement. Its template opens with a work-product header, which differs by role according to the plugin configuration. The title and four fields follow:

```markdown
# Matter: [Client] — [short description]

**Slug:** [slug]
**Opened:** [YYYY-MM-DD]
**Status:** active
**Confidentiality:** [standard / heightened / clean-team]
```

Six sections come next: Parties, Matter type, Key facts (2–5 sentences), Matter-specific overrides, Related matters and Notes on confidentiality.

Two of these deserve a closer look. Matter-specific overrides holds, in the template's words, "Any deviation from the practice-level playbook that applies to this matter and only this matter." The sample entries cover a liability cap, the tone to take with a counterparty, and governing law. Notes on confidentiality is filled in when a matter is heightened or clean-team. It explains why the matter carries that level, names who may see its files, and states whether cross-matter context (reading across matter folders) is permissible even if the global setting is on.

`history.md` records what happens over time. The skill defines it as an append-only event log whose most recent entry sits at the top. It begins with one dated entry:

```markdown
## [YYYY-MM-DD] — Matter opened

Intake completed. Slug: `[slug]`. Status: active.
```

That seed entry also leaves room for any initial context worth preserving beyond `matter.md`, such as "Opened in response to inbound MSA draft from [counterparty]."